**README excerpt: a command-line console for Claude Managed Agents**

*What the console does.* This Python tool wraps the session event stream of Claude Managed Agents, a beta feature. All communication with a session is made of events that flow two ways. The console sends events to the agent, and it reads the events that the session returns. Its screen has one control for each thing this model allows: watching responses stream in, interrupting or redirecting a running session, and replying when a session pauses for input.

*Model picker.* The console offers the Claude 5-series models that the event stream supports, plus claude-mythos-preview, which is also supported.

```python
MODEL_CHOICES = [
    "claude-haiku-5-5",
    "claude-sonnet-5", "claude-sonnet-5-5", "claude-sonnet-5-6",
    "claude-opus-5", "claude-opus-5-5", "claude-opus-5-6",
    "claude-fable-5", "claude-fable-5-1", "claude-fable-5-2",
    "claude-mythos-5", "claude-mythos-5-1", "claude-mythos-5-2",
    "claude-mythos-preview",
]
```

Notice that the suffixes differ by family. Fable and Mythos continue with `-5-1` and `-5-2`, Opus and Sonnet continue with `-5-5` and `-5-6`, and Haiku has the single 5-series entry claude-haiku-5-5. The platform supports several Claude 4-series models too, which this picker leaves out by choice.

*What remains after you quit.* Closing the console does not remove a conversation. Sessions are stateful resources, so a transcript stays in place until you delete it. The session event stream is also ineligible for Zero Data Retention (ZDR), unless you run self-hosted Managed Agents under Legacy ZDR.